# Questions and answers: the two JSON files in the Claude Code ROI guide's reporting and deployment steps

**Which files are these?** The Claude Code ROI guide in the anthropics/claude-code-monitoring-guide repository shows `.claude.json` for connecting Claude Code to Linear and `managed-settings.json` for turning on telemetry across an organization.

**What goes in `.claude.json`?** It holds the definition of the Linear MCP (Model Context Protocol) server, which reports use to analyze team velocity. Editing the file is the guide's alternative to adding the server from the command line. The entry is named `linear`, sits under `mcpServers`, has the type `stdio` and runs `npx`:

```json
{
  "mcpServers": {
    "linear": {
      "type": "stdio", 
      "command": "npx",
      "args": ["-y", "mcp-remote", "https://mcp.linear.app/sse"]
    }
  }
}
```

**What goes in `managed-settings.json`?** The guide's example has two blocks:

```json
{
  "telemetry": {
    "enabled": true,
    "endpoint": "https://your-otel-collector.company.com:4317",
    "headers": {
      "Authorization": "Bearer ${OTEL_TOKEN}"
    }
  },
  "exporters": {
    "metrics": "otlp",
    "logs": "otlp"
  }
}
```

The `telemetry` block switches collection on, names the organization's OTel (OpenTelemetry) collector on port 4317, and sets a bearer token header built from `${OTEL_TOKEN}`. The `exporters` block assigns `otlp`, the OpenTelemetry protocol, to metrics and to logs.

**Is that endpoint real?** No. The URL is a placeholder that stands for the organization's own collector.

**How does the managed file get deployed?** The guide says to push it out through an MDM (mobile device management) solution or a configuration management tool.

**Can a developer switch telemetry off afterward?** The guide says users can't disable it, and it gives consistent data collection as the result.